Before agreeing to look after a Model Context Protocol (MCP) SDK, Ingrid wants to tell her manager honestly what the commitment involves. She guesses that it is mostly merging pull requests.

The Maintainer role on the MCP Contributor Ladder is broader. A Maintainer owns the operational health of the area, including test stability, documentation currency, the release process and milestone planning. She would review escalated decisions within the project's escalation timelines, and make sure that proposals reaching Core Maintainers are refined and account for ecosystem-wide impact.

People work is part of it too: mentoring Members and sponsoring future Maintainers. Ingrid would also speak for the SDK's users, represent MCP externally when asked, and take part in roadmap and governance discussions and in the project's GitHub and Discord channels.